Inheriting a ten-year-old codebase, engineering manager Viktor sees three gaps: years of shortcuts nobody has ranked, thin tests, and no guide for new starters. Anthropic's knowledge-work engineering plugin, in the `anthropics/knowledge-work-plugins` repository, has a skill for each, and Claude uses skills automatically when they are relevant. The `tech-debt` skill identifies, categorizes and prioritizes technical debt and builds a remediation plan, which gives Viktor an order for the cleanup. The `testing-strategy` skill designs test strategies across unit, integration and e2e (end-to-end) coverage and creates test plans. The `documentation` skill writes and maintains technical documentation, namely READMEs, API docs, runbooks and onboarding guides, the last being what his next hire will read first.